Hana leads a mobile team whose Claude Code plugin catalogs live in several GitHub repositories under one organization. Hoping to register them all at once, she typed the organization name followed by a slash and an asterisk, and it didn't work.

When you register a marketplace in Claude Code with a `github` source, the `repo` field has to identify a single repository. The command `claude plugin marketplace add` rejects `owner/*` as not a valid `owner/repo` shorthand. Writing it in the `extraKnownMarketplaces` setting is no better: Claude Code reads `owner/*` literally, and the clone fails.

Hana needs one registration per repository:

```bash
claude plugin marketplace add acme-mobile/ios-plugins
claude plugin marketplace add acme-mobile/android-plugins
```

The wildcard form is valid only in the policy lists `strictKnownMarketplaces` and `blockedMarketplaces`, where it requires Claude Code v2.1.223 or later.